**Q: We run quite a few organizations under one Claude for Government tenant, and I've been dreading setting each one up by hand. Do I really have to go through them one at a time to give them a common baseline?**

No. A tenant administrator can set tenant-wide defaults for product behavior from one place: the tenant-level Config page in the Claude for Government admin portal. Go to **Settings > Config** while you are in the tenant view and choose your defaults there. The tenant page carries the same list of settings as an organization's Config page, so the options will match what you would see for an individual organization. If you also want to stop organizations from changing a particular setting, the same page lets you lock it.